A synced plugin in Claude Code is a plugin that you added to your Claude account and that Claude Code downloads the next time you start a session signed in to that same account. To load it, run this command in the session, or start Claude Code again:

```
/reload-plugins
```

Syncing doesn't run in reverse: a plugin you install from the Claude Code command line isn't added to your claude.ai account.